**Q: A legacy service of ours runs on older Claude 4 models. Where are they still offered, and what does prompt caching cost on them?**

These four models are retired except on specific platforms:

- **Claude Opus 4.1:** Claude Models on Google Cloud (Google managed) and Bedrock
- **Claude Opus 4:** Claude Models on Google Cloud (Google managed)
- **Claude Sonnet 4.5:** Amazon Bedrock (bedrock-runtime)
- **Claude Sonnet 4:** Claude Models on Google Cloud (Google managed)

Per million tokens, both Opus models cost $15 for base input, $18.75 for 5-minute cache writes, $30 for 1-hour writes, $1.50 for cache hits and $75 for output. Both Sonnet models cost $3 for base input, $3.75 for 5-minute writes, $6 for 1-hour writes, $0.30 for hits and $15 for output.